**Q: Chronology vs. element chart: what's the difference?**

They organize evidence along different axes. The `/claim-chart` skill in Anthropic's claude-for-legal `litigation-legal` plugin puts it this way: "the chronology is the timeline; the element chart is the proof matrix." The `litigation-legal:chronology` skill gives you the matter's timeline. The element chart lists the elements of a cause of action or defense and maps the evidence to each one, with pin cites, so that gaps in proof show up. The two feed each other in one practical way: an entry from the chronology often becomes the evidence cite in a cell of the element chart.